`disableDeepLinkRegistration` is the Claude Code setting that matters when a corporate launcher policy meets `claude-cli://` deep links. A session opened from such a link starts in a new terminal without the launcher configured in `CLAUDE_CODE_PROCESS_WRAPPER`. Setting `disableDeepLinkRegistration` to `"disable"` before a new user first runs Claude Code prevents deep links from opening sessions for that user. The setting doesn't remove a handler that is already registered, so for a user who has one, deep links keep opening sessions.